**Measuring how much extra an AI writes**

The surplus text in an AI model's reply can be seen with two prompts. First comes a question that a single sentence could answer, sent with no length instruction. Next comes the same question with "Answer in one sentence." added. Whatever difference in length separates the first reply from the second reflects the model's default toward verbosity, a fingerprint of fine-tuning. Claude Academy calls this procedure the verbosity test in its lesson "How AI Gets Its Character."